**Origin validation in the MCP Inspector cannot be disabled**

There is no way to switch off the MCP Inspector's check of the browser's origin. Supplying an empty list does not do it, because a blank value simply restores the default. The way to get an origin accepted is to list it in full: `http://192.168.1.50:6274` counts, while the scheme-less `192.168.1.50:6274` is discarded and triggers a warning. These rules govern the `ALLOWED_ORIGINS` variable.